Bulk user administration in Zoom Contact Center has batch APIs to create, update and delete user profiles and to update user status, each matching a single-user version. Those eight APIs share a classic Zoom OAuth scope with assigning and unassigning inbox access users and with Command control of a user. The scope, meant for viewing and managing all contact center users' details, is given as `contact_center_user:write:admin` in the `classic-scopes.md` reference of the Zoom plugin (anthropics/knowledge-work-plugins).